A used-car research agent checks listings, recall notices and owner forums before it recommends a model to a buyer. Its responses arrive packed with search results and fetched pages that Claude has already used, and the backend has a hand-written filter that throws them away before anything reaches the phone app.

The web search tool and web fetch tool gained a parameter for this on June 11, 2026. `response_inclusion` dropped consumed result blocks from the API response, and it was aimed at agentic workflows, where an agent makes many lookups on its way to an answer.

The parameter came with two specific tool versions, `web_search_20260318` and `web_fetch_20260318`, so the agent has to declare those versions to use it. Neither needed a beta header. Since this agent both searches and fetches, the developer updates both tools.